A research analyst, Wen, writes Python scripts whose top lines are a jumble of libraries, and colleagues can't tell what her functions accept or return. Her lab also has some Go, Rust and Ruby.

The sample `references/style-guide.md` in the `code-standards` skill addresses this. It comes from `code-quality`, the made-up example Claude Code plugin in plugin-dev's plugin-structure skill (anthropics/claude-plugins-official). Imports go in the order standard library, third-party, local, and all function signatures use type hints:

```python
import os
import sys

import numpy as np
import pandas as pd

from app.models import User
from app.utils import helper

def calculate_average(numbers: list[float]) -> float:
    return sum(numbers) / len(numbers)
```

The guide marks mixed import order and an unhinted `def calculate_average(numbers):` as bad. For other languages it points to separate files: `references/go-style.md` for Go, `references/rust-style.md` for Rust and `references/ruby-style.md` for Ruby.